Kenji, an IT lead at a travel agency, keeps an inventory of what each plugin exposes before colleagues start using it. An agent has asked about an AI caller that books restaurant tables for clients, and Kenji needs the exact tool names for his records.

The plugin is PlaceCall, listed in the Claude marketplace on claude.com, which places real outbound phone calls to US businesses on the user's behalf. It provides five tools:

- `answer_question`
- `get_call_result`
- `place_call`
- `prepare_call`
- `suggest_places`

Kenji records those five names alongside what the plugin does overall: it suggests businesses to call, places calls after the user confirms the number and brief, relays the user's answers during a call, and returns a structured result with a transcript.